Support tickets at a car rental company arrive with strings like `rbac_group_01UvWxYzAbCdEfGhIjKlMn`. The helpdesk bot's developer wants it to reply with the team's name and say whether the bot can change that team.

One Admin API call answers both. `GET /v1/organizations/rbac_groups/{rbac_group_id}` returns a single Claude Enterprise group by its ID, given an Enterprise Admin API key with `read:rbac_groups`. The Anthropic Python SDK method is `retrieve`, in the beta namespace:

```python
import anthropic

client = anthropic.Anthropic()
group = client.beta.organization.rbac_groups.retrieve(
    "rbac_group_01UvWxYzAbCdEfGhIjKlMn"
)
print(group.name, group.source_type)
```

A `source_type` of `direct` means the enterprise created the group in claude.ai organization settings or through the API, and the API can modify it. A value of `scim` means the identity provider provisioned it. The bot can read such a group, but renaming it, deleting it or changing its membership returns 400.